Slides going out to clients may need a watermark, and the Claude app can add one by batch inserting images across different file types and returning the marked versions. A deck that should show revenue growth can get a GIF that Claude builds from an Excel file and puts into the presentation. For a plotted chart, a user can ask for matplotlib by name, for example requesting monthly revenue for Q3 2024 with a trend line and the highest month highlighted. These visual tasks all belong to Claude's file creation feature.